Two developers at a fitness studio disagree. Diego copied a Zoom path out of a sample workflow, while Hana found the path spelled out in an endpoint table, and they want to know which one to treat as correct.

The Zoom plugin, a partner-built Claude plugin in anthropics/knowledge-work-plugins, settles the division of labor in its Scheduler reference, `references/scheduler.md` in the rest-api skill. That file says it is for endpoint discovery and inventory, with paths generated from the official Zoom API Hub `paths` object. The skill's `examples/` folder, written as `../examples/` from the reference, is for orchestration patterns and is not the canonical source of path names. Hana's table wins on the question of the path. Diego can still use the examples to see how calls are orchestrated, checking each path against the reference.